A parser in a robotics lab's chat exporter throws on content types it has never met, always in conversations where Claude went on to work in a cloud session. The developer assumed that such work lived in a separate record.

For Claude Enterprise organizations, the Compliance API returns a chat in the unified Claude experience like any other chat, and one that continues in a session in the cloud comes back as a single chat. Claude's work there appears within each message's `content` from `/v1/compliance/apps/chats/{chat_id}/messages`. A `tool_use` block carries the tool's `name` and `input`. A `tool_result` block carries the output and is matched to its call by `tool_use_id`.

The parser needs a branch for each of the two block types. It should also expect that a `tool_result` block can hold connector text kept in a file, and that there are documented exceptions that chat messages do not return.